`end_turn` was the stop reason on Claude's second response in the cancellation example of the Claude Cookbook customer service agent recipe (published April 3, 2024; Python `anthropic` SDK; model set to `claude-opus-5-5`). That response arrived after the `cancel_order` tool result had been sent back, and it contained a single text block. The recipe's `chatbot_interaction` function, which sends a user message and processes tool calls, printed the block's text and returned it:

```python
final_response = next(
    (block.text for block in response.content if hasattr(block, "text")),
    None,
)
print(f"\nFinal Response: {final_response}")
return final_response
```